An online bookshop's recommendation worker signs in to the Claude API with a JWT from its identity provider. The team wrote a handler that reads the failure text and branches on it: one path for expired tokens, another for claim mismatches. Neither branch ever fires, since the text never changes.

The handler cannot work with Workload Identity Federation (WIF). Whenever `POST /v1/oauth/token` denies an assertion (the JWT submitted for exchange), it returns `401 authentication_error` with the fixed message `Authentication failed`. An expired token, an issuer mismatch, an unknown signing key and unmatched claims all look identical in the response.

This opacity is deliberate. If errors were distinguishable, a caller could probe how a federation rule is configured by watching which check failed. The team should drop the text-based branches and read the deny reason from the authentication history in the Claude Console.